Orchestration in a Claude Managed Agents workflow run (beta) belongs to the workflow, the program that the session's agent wrote to run many agents. Each agent returns its result to that program, and the session's own agent does not receive it. The program determines which agents run next and writes the prompts they work on. It can also take the result from one agent and pass it along to another.